**I saw an Atlassian listing in the Claude marketplace. What does it actually let me do?**

The Atlassian connector, listed at claude.com/marketplace/plugins/atlassian-connector, lets you search, read and update content in your Atlassian apps from Claude. The listing names Jira, Confluence, Bitbucket and Loom, and adds "other Atlassian apps" to that group. Access works through your existing Atlassian permissions, so Claude acts with the rights you already hold in those apps. The listing's own one-line summary reads: "Search, read and update Jira, Confluence, Bitbucket, Loom and other Atlassian apps with your existing Atlassian permissions." An "Add to Claude" link appears on the same marketplace page.